An onboarding coordinator asks her company's developer for an internal page with two views: an index of the short videos recorded in Zoom, and a detail view that opens when someone picks one.

The Zoom Clips API has one operation for each view. Both sit under the Clips tag in the Clips reference of the partner-built Zoom plugin for Claude:

```
GET /clips            List all clips   GetUserClips
GET /clips/{clipId}   Get a clip       GetClipById
```

The developer calls `GET /clips`, operation ID `GetUserClips`, to fill the index. For the detail view he calls `GET /clips/{clipId}`, operation ID `GetClipById`, replacing `{clipId}` with the identifier of the chosen clip. The base URL is `https://api.zoom.us/`. Scopes are defined per operation, so the reference advises checking each operation's Zoom API Hub page for the exact scope names before implementation.